A consultancy installs the same meeting-notes tool for customers who buy from different clouds. Its developer has started a lookup table with a separate model name per provider, assuming each one spells Claude Sonnet 4.6 differently.

Most of that table collapses into one string. The model ID, the identifier that selects a model in a request, is `claude-sonnet-4-6` on five platforms:

- Claude API
- Microsoft Foundry
- Claude Platform on AWS
- Claude Models on Google Cloud (Google managed)
- Claude Models on Google Cloud (Anthropic managed)

The tool can therefore use `claude-sonnet-4-6` as its default value. One override is needed: Amazon Bedrock's `bedrock-runtime` endpoint identifies Claude Sonnet 4.6 as `global.anthropic.claude-sonnet-4-6`. Claude Platform on AWS is a separate platform from Amazon Bedrock and keeps the plain ID.